Sending alarm notifications to an SNS topic is the example used to show how the Claude Code Agent demo's infrastructure can be extended. A topic is created with `new sns.Topic(this, 'AlertTopic', ...)` and then attached to the memory alarm:

```typescript
memoryAlarm.addAlarmAction(new cdk.aws_cloudwatch_actions.SnsAction(alertTopic));
```

Any such change follows three steps: edit the stack file, preview with `cdk diff`, and apply with `cdk deploy`. The stack file in question is `lib/claude-code-stack.ts`, as the infrastructure README of the archived repository anthropics/riv2025-long-horizon-coding-agent-demo explains.